**`claude --safe-mode`: managed configuration that stays on**

`claude --safe-mode` disables your Claude Code customizations, but when an organization manages Claude Code, some managed configuration keeps running. The policy in managed settings stays on, as do status line and file-suggestion commands set in managed settings. Command, HTTP, prompt, and agent hooks set in managed settings also remain active. In v2.1.326 or later, safe mode additionally keeps command, HTTP, prompt, and agent hooks in force-enabled plugins, plus your organization's mods.